Migration guides on Claude Platform are the place to check a model's breaking changes before moving existing code to Claude Opus 5.6, Claude Fable 5.2, or Claude Mythos 5.2. A second check applies to organizations that have a zero data retention (ZDR) arrangement. Such an organization should review the model's data retention requirements before using that model.